A 400 error from the Messages API on Claude API version `2026-10-21` can come from a `text` block sent in a `user` message. Nesting the block inside a `search_result` block makes no difference, because the request is rejected whether the block is at the top level of the message or wrapped that way. The trigger is a `citations` array on that `text` block with one or more entries.